**Briefing: what Intralinks DealCentre AI can see and draw on**

*What is it?* Intralinks DealCentre AI is an MCP (Model Context Protocol) server listed on the Claude marketplace at claude.com/marketplace/plugins/intralinks-dealcentre-ai. It links Claude directly to a user's deals, providing AI-powered access to DealCentre AI data rooms, the document collections used in M&A (mergers and acquisitions) due diligence.

*Which documents can a tool call reach?* Only those that the authenticated user already has permission to see in the DealCentre platform. The listing makes this claim for every MCP tool call, without exception.

*Why is the scope that narrow?* The listing attributes it to design. Its AI capabilities are "embedded natively in DealCentre rather than layered on as a separate integration," and the per-user scoping follows from that.

*Could the connector be working from old permissions?* According to the listing, no: "There's no separate copy or cache of permissions the connector could serve stale data from."

*What happens when access changes?* If a document's access is changed or revoked, the listing says the tools' results reflect that change immediately.

*Where do AI answers come from?* The server's "Ask Link" AI tool takes natural-language questions and answers them with the deal's own documents as its only source material. Its answers include citations that point back to the underlying files.

*How do these limits fit together?* Two boundaries are described. Ask Link confines its source material to the deal's documents, and the permission scoping confines every tool call to what the signed-in user is allowed to see.